Standard tool calling in the Claude API loads all tool definitions into the context window up front, with no search step. It is a better fit than the tool search tool in three cases: the application has fewer than 10 tools, every tool is used in every request, or the tool definitions are small, at less than 100 tokens total.